**Can someone give me a copy-paste curl command to kill a running batch? I have my API key and the batch ID, but I have no idea what goes in the body.**

Nothing goes in the body. Canceling a Message Batch on the Claude API is an empty POST, with the batch ID in the URL:

```bash
curl https://api.anthropic.com/v1/messages/batches/$MESSAGE_BATCH_ID/cancel \
    -X POST \
    -H 'Content-Length: 0' \
    -H 'anthropic-version: 2026-10-21' \
    -H "Authorization: Bearer $ANTHROPIC_API_KEY"
```

Set `MESSAGE_BATCH_ID` and `ANTHROPIC_API_KEY` in your shell first. The `Content-Length: 0` header marks the empty body, and the key travels as a bearer token. Run it before the batch finishes processing, and note that non-interruptible requests already in progress may still complete.